**Q: I've finally got Claude reviewing data rooms the way our group likes. Do I have to re-explain all of this on the next deal, and does everyone on my team have to figure it out separately?**

No. Save the work as a custom skill in Claude Cowork. Tell Claude your rules, such as your summary format and the provisions you flag on every deal, then prompt:

```
Make what we've done in this task so far into a skill called /data-room-review.
```

Review the skill, and save it if Claude hasn't already. It runs with your standards from then on. Share it with teammates and the corporate team runs the room the same way, so the issues list reads consistently whoever picks up a folder.